The owner of a loss-making manufacturer is reviewing a profit forecast and asks whether the tax line and subtotals can be trusted. The 3-statement-model skill, in the model-builder plugin of Anthropic's anthropics/financial-services repository, gives Claude six Income Statement quality checks to perform after populating a template. Revenue figures must match source data for historical periods. All expense line items must sum to reported totals. The subtotals, which are Gross Profit, EBIT, EBT and Net Income, must calculate correctly. The tax calculation logic must be appropriate and handle losses correctly, the point most relevant to this owner. Forecast drivers must reference the assumptions tab with no hardcodes, meaning no typed-in values in place of formulas. Finally, period-over-period changes must be directionally reasonable.